A DevOps engineer finds that his company's custom safety rules hold inside Claude Desktop on 3P, but not when he types `claude` in a terminal on the same laptop.

The company set its rules with `autoModeRules`, the Claude Desktop key that tunes the Auto mode classifier, which reviews Claude's actions and blocks those it judges risky. That key applies to tasks and Code sessions. A `claude` command that runs in a terminal or in a session's shell doesn't get it.

To cover that command, the administrator deploys Claude Code's `autoMode` settings in Claude Code managed settings on each device. `autoModeRules` takes the value of those same `autoMode` settings, so the lists are written the same way. The two can be used together: a session that gets both `autoModeRules` and managed `autoMode` settings combines the lists.